Some features may turn off or change once an organization has Anthropic encrypt stored Claude data with the organization's own key, and some data stays under Anthropic's key. Which features and which data are affected depends on the product, so an answer for Claude Enterprise should not be assumed for Claude Platform. Checking the coverage for the product in use belongs before the setup of customer-managed encryption keys (CMEK).